**I'm switching to Claude. Do I have to dig my old assistant's memories out over dozens of chats?**

One chat should do it. Anthropic recommends an export prompt for Claude's memory import that is written to gather all of your context in a single conversation with the other service. It opens like this:

```
I'm moving to another service and need to export my data. List every memory you have stored about me, as well as any context you've learned about me from past conversations. Output everything in a single code block so I can easily copy it. Format each entry as: [date saved, if available] - memory content.
```

The single code block lets you copy everything at once, and each entry carries its date when the service has one. Claude's import flow, available on the web and Claude Desktop, shows the full prompt.